# Field Guide: Three Benchmarks Behind Anthropic's Cost Measurements for Claude

Anthropic's cost and intelligence results for Claude Platform come from test sets that differ in size, grading and shape. Knowing what a set contains tells you which of your workloads it resembles.

**DeepSWE** (Datacurve, arXiv:2607.07946, 2026) is closest to extended coding work. It holds 113 original long-horizon engineering tasks across five languages, and program-based verifiers check the results. Anthropic reports cost per task as the run total divided by 113. Its single-model effort sweeps, which test one model at several effort levels, are single runs. They are priced from token counts, which is a cache-aware approximation.

**GPQA Diamond** (Rein et al., 2023) is graduate-level question answering: 198 questions, model-graded against reference answers. In two runs per configuration on October 7, 2026, at each model's default effort and with refusals scored as wrong, Claude Opus 5.5 reached 91% and Claude Haiku 5.5 alone reached 85%, a gap of 6 points. Restricted to the questions it answered, Claude Opus 5.5 scored 93.5%.

**The internal defect-search benchmark** represents work that is larger than one context window. About 22 million tokens from 14 public Python package sources contain 130 planted defects, and grading is deterministic. The corpus was cut into 201 parts and run on Claude Managed Agents, ten runs per configuration. A model working by itself got one session for each part and received the findings collected up to that point. In every configuration, a last session without subagents assembled the findings.

| Benchmark | Size | Grading |
| --- | --- | --- |
| DeepSWE | 113 tasks | Program-based verifiers |
| GPQA Diamond | 198 questions | Model-graded against references |
| Defect search | 201 parts, 130 defects | Deterministic |